`onSessionJoin` is the delegate callback where the partner-built Zoom plugin's Video SDK Linux bot example turns on audio. It fetches the audio helper, starts audio and subscribes so that raw audio callbacks arrive. Mixed audio then lands in `onMixedAudioRawDataReceived`, which reads the buffer, its length and the sample rate.

```cpp
void onSessionJoin() override {
    IZoomVideoSDKAudioHelper* audio = video_sdk_obj->getAudioHelper();
    audio->startAudio();
    audio->subscribe();  // For raw audio callbacks
}

void onMixedAudioRawDataReceived(AudioRawData* data) override {
    char* buffer = data->GetBuffer();
    unsigned int len = data->GetBufferLen();
    unsigned int sampleRate = data->GetSampleRate();
}
```